**Q: Someone is sharing their screen and my Zoom RTMS app gets nothing from it. I asked for video, and screen share counts as video, doesn't it?**

It doesn't. Screen share is separate from video in Zoom RTMS, and the RTMS troubleshooting guide in the partner-built Zoom Plugin for Claude names that as the cause when no screen share data arrives during an active share. Requesting VIDEO (2) alone leaves it out. Include DESKSHARE (4) in `media_type`, the handshake bitmask that selects which media you receive:

```javascript
media_type: 4   // Just screen share
media_type: 5   // Audio + screen share
media_type: 32  // All media
```